**Code-running permissions and Claude Tag's Google Cloud identity**

Permissions that let Claude run its own code as a service account, for example on a virtual machine, must not be granted to a Claude Tag Google Cloud identity connection. The rule covers both forms of the connection: the federated identity when roles are granted to it directly, and the dedicated service account when Claude acts as one. Code running that way could obtain a Google credential that works outside Claude. Admins should check each role they grant for permissions of this kind, such as `iam.serviceAccounts.actAs` and `aiplatform.customJobs.create`.